**What prompt evaluation can do**

Prompt evaluation, the automated testing of how well a prompt works, gives a developer on the Claude API three abilities. The first is testing Claude's outputs against expected answers. The second is comparing different versions of the same prompt. The third is reviewing outputs for errors. Each of these is a way of measuring the effectiveness of a prompt rather than a technique for writing one.